The `server_tool_use` block records what Claude is doing when a Claude API request includes the code execution tool, a server-side tool that runs code in a sandboxed container on Anthropic's infrastructure. Its companion, the `text` block, holds Claude's explanation. A response from this tool interleaves text with tool result blocks, so explanations, actions and results are mixed together in one response instead of arriving as one piece of prose. Code that processes the response should handle each block according to its type.